**Three states of `actor.groups` and what each one means**

`actor.groups` takes one of three forms in an Inference hooks request sent to a Claude Enterprise organization's AI security server. A list of objects, such as `[{ "name": "Finance" }]`, gives one group `name` per object. An empty list states that the user is in no groups. Null or an absent key states that the groups aren't known. The server has to handle all three, and the last one calls for a default policy because it is not equivalent to an empty list.